Farm-equipment dealers use a vendor's Claude-powered parts assistant, and the vendor's support lead asks what staff could actually read if one of those conversations were flagged for possible misuse.

The answer depends on one line in the Terraform `main.tf` for Enterprise Frontier Safeguards (EFS) on Claude models on Google Cloud (Google managed), a beta that Google Cloud calls Preview. Inside `module "anthropic_cms"`, keep:

```hcl
contents = "records_transcripts_cases"
```

This setting is there so that the platform, here the vendor, can review possible misuse. With it, the vendor's Cloud Storage bucket holds three things. Records are encrypted copies of prompts and responses. Safety Cases are stored alongside them. The third kind is readable text copies of the prompts and responses that were flagged.